**A mod's `Image` inside tmux**

A mod's `Image` in Claude Code was improved in version 2.1.310 so that it draws inside tmux, where it had shown only its `alt` text. Drawing depends on tmux having `allow-passthrough` and `focus-events` on. It works in kitty, Ghostty, and iTerm2 3.5+ with fullscreen rendering.